As many as 804 tokens of automatic system prompt are billed on Claude Opus 4.7 when a Claude API request provides a tool and uses `tool_choice` `any` or `tool`. Under the same settings, Opus 4.6 and Sonnet 4.6 add 589; Opus 4.5, Sonnet 4.5 and Haiku 4.5 add 588; Sonnet 5 adds 474; Opus 4.8 adds 410; Opus 5 and Haiku 5.5 add 406; and Opus 4.1, Opus 4 and Sonnet 4 add 315. Anthropic lists no such figure for Opus 5.6, Opus 5.5, Sonnet 5.6 or Sonnet 5.5. These numbers measure the tool use system prompt.